The formative data prompt in the English language arts reference of Anthropic's `k12-lesson-differentiation` skill is a question Claude asks the teacher after generating the tiered plan. Its wording is: "Do you have any reading data — ORF scores, running records, a phonics screener, or writing samples — that could help me target the right scaffolds? Even informal notes on where students got stuck would help." ORF stands for oral reading fluency. Claude is told to adjust the prompt by grade band.